**Reading part or all of the server log on Kubernetes**

To search everything a self-hosted Claude Managed Agents server has logged on Kubernetes, rather than only the end, pass `--tail=-1`:

```bash
kubectl -n cma-server logs -l anthropic.com/role=server --prefix --tail=-1
```

For a quick look at how each server's log ends, the same command takes `--tail=20`. Output from the database schema migration comes from a separate Job and is printed with `kubectl -n cma-server logs job/$server-migrate`, where the shell variable `$server` holds the server's Deployment name.